Priya runs sales operations for a small flooring distributor. Her team keeps its prospects, open opportunities and customer details in Zoho CRM, and she wonders whether any of that routine work could be automated from Claude.

The Claude marketplace has a listing that fits her question. It is called Zoho CRM, it sits at claude.com/marketplace/plugins/zoho-crm, and it is described as an "MCP Server for Zoho CRM Workflows". An MCP server exposes a set of tools that Claude can use once it is connected. According to the listing, it uses MCP to automate Zoho CRM leads, deals and contacts using actions, which covers the three kinds of data Priya cares about.

To start, she opens the listing page and selects Add to Claude, which opens in a new tab.